**Questions and answers: how the product-legal cold-start interview fits itself to a user**

The `cold-start-interview` skill belongs to the product-legal plugin in Anthropic's anthropics/claude-for-legal repository. It gathers what the plugin needs to calibrate legal risk for one company.

*What does it ask about the business and its regulators?*
Part 1 covers what the company makes, who uses it, and whether it is consumer, B2B or both. It asks whether the industry is regulated and under which regimes, which regulators the company knows closely, and whether there are active consent decrees or active investigations. If the product is international, it asks which countries matter most for legal calibration.

*How precise must the geography be?*
Even a rough jurisdiction footprint is fine. The user says whether users are US-only, US + EU or global, and where employees and data centers are located. One more question targets markets with disproportionate influence on risk calibration, for example heavy EU exposure, a specific state regime, or a country whose local regulator is in dialogue with the company.

*How is risk appetite captured?*
Leadership is placed on a conservative / middle / aggressive scale, with any differing category noted. The user also says whether "move fast and defend later" or "get it right before we ship" describes the posture, and whether it changes by product area. These answers set what `/launch-review` and `/is-this-a-problem` treat as a P0 blocker (something that stops a launch) versus an FYI.

*What if the practice is unusual?*
For work such as maritime, military justice, tribal court, pro bono panel, academic consulting, amicus-only, public international law or international arbitration, the skill tells Claude to build the user's practice profile from a free-form description. Template fields are flagged as filled, adapted or left empty because they don't apply. The skill holds that a sparse, true profile is better than a forced fit.